**Our chat UI streams every response. A colleague says that rules out compaction on the Claude API, and that you can't control when it fires anyway. True?**

Neither claim holds. Compaction in the Claude API works with streaming, so a streaming chat interface can use it. Its trigger, the condition that sets compaction off, is configurable. The real constraints lie elsewhere: compaction depends on supported models and on beta headers. Before you build on it, confirm that the Claude model you call is one of the supported ones and that your requests send the beta headers it needs. After that, set the trigger config and test it with your streaming code.